**Worked example: changing the file store on a self-hosted Claude Managed Agents server**

An operator runs the Files API preview on a self-hosted Claude Managed Agents server and wants to replace the file store, the place where file contents live. What happens to existing files depends on whether the first store was a bucket or a directory. One rule covers both cases: files stay in their first store, so the old one should be kept.

*Case 1: bucket A to bucket B.* Files saved before the change are still in bucket A. The operator leaves bucket A in place and preserves the server's access to it. Under that condition the server goes on reading those earlier files.

*Case 2: a directory to a bucket.* A single-host server began with a directory and now uses a bucket. The files written to the directory have not moved, and they produce a `500` error. They return that error until the operator switches the store back to the directory, which is possible only if the directory was kept.

To check the result, the operator has to pick a caller that can see enough. Administrators and the server API key reach every file, so either one suits a check across the whole deployment. A colleague who holds the `developer` or `user` role gets a narrower view, limited to what that person uploaded and the files of sessions that person can read. A file that such a colleague can't reach may simply be outside the role's scope, which says nothing about whether the store change affected it.